**Q: Running the Claude Code self-hosted Agent Proxy in Kubernetes on AWS. If I skip giving the pod an IAM role, it just has no AWS access, correct?**

Not necessarily. If the pod has no role or other AWS credentials of its own and can reach instance metadata, the self-hosted Agent Proxy uses the node's role.

Give the proxy's pod its own IAM role through EKS Pod Identity or IAM roles for service accounts (IRSA). Do this before you add an `identity: aws_credentials` entry to the proxy's secrets file, which is the entry that makes the proxy sign sessions' requests as its AWS identity. The order matters because, by default, sessions can make the calls that identity has permission for on the hosts the entry lists.